A sales director at a staffing firm has seen too many prep documents that are walls of numbers his reps never read. He asks whether the company briefing his team is about to request will be more of the same.

The tear-sheet skill in the partner-built S&P Global plugin (anthropics/financial-services on GitHub) describes its Sales / Business Development version as the most narrative-driven type it offers. In its words, it "reads like a briefing memo, not a data sheet." Financials are simplified to scale and trajectory, meaning how large the company is and which way it is heading.

The default length is 1-2 pages. There is no strict convention on that length, and the skill's instruction is to prioritize readability over compression, so his reps should get a memo they can read through, not a page packed tight with figures.